Nadia's machine learning project sits on a powerful server, and she edits it from a thin laptop through JetBrains Remote Development with PyCharm. She installed the Claude Code plugin on the laptop and restarted, yet no Claude Code features appear in the IDE.

The plugin went on the wrong machine. With JetBrains Remote Development, the Claude Code plugin must be installed on the remote host, which here is Nadia's server, and not on the local client machine, her laptop. She installs it through **Settings → Plugin (Host)** and then restarts the IDE. The plugin also doesn't bundle the Claude Code CLI: it runs the `claude` command in the IDE's integrated terminal and connects to it, so the CLI has to be installed as well.